**Refreshing AWS tokens and supplying Bedrock keys in Claude Code**

For an AWS token refresh that runs in the foreground, such as `aws sso login`, Claude Code version 1.0.53 provided a helper script setting called `awsAuthRefresh` on July 18, 2025. A refresh operating in the background with an STS-like response used the companion setting from that release, `awsCredentialExport`. People authenticating with a Bedrock API key had gained their option a week earlier, on July 11, 2025, when version 1.0.51 began accepting such keys through the environment variable `AWS_BEARER_TOKEN_BEDROCK`.